# Troubleshooting: Validate Plugin Marketplace Archive

These entries cover `POST /v1/organizations/plugin_marketplaces/validate_archive` in the Claude Plugins API, which tests whether a zipped plugin marketplace would synchronize into claude.ai. The API is limited to Claude Enterprise organizations and is unavailable where HIPAA readiness is enabled.

**The request returns 400.** Inspect the form-data body. It must contain a single `archive` file part that has a filename. A missing filename, a second archive part or any additional form field causes a 400.

**The request returns 413.** The `.zip` is larger than the 32 MB maximum. When rebuilding it, use DEFLATE or STORE compression, with the marketplace contents at the root or wrapped in one folder.

**You are unsure which headers to send.** `anthropic-beta: ce-plugins-2026-09-01` is optional. A request that omits it has to carry `anthropic-version`.

**A bad archive produced a report instead of an error.** This is expected. An archive that cannot be read as a marketplace is reported, not refused, and the report has `valid: false`. Read `manifest_error`, which is set when nothing could be validated because the archive could not be read or `marketplace.json` is missing, malformed or over a limit. The field is null otherwise, and `manifest_error_code`, its stable identifier, is null along with it.

**A plugin source that exists is reported as not found.** Check whether it is private. Validation fetches plugin sources outside the marketplace from GitHub anonymously, so a private source shows up as not found or as needing a GitHub sign-in.

**A plugin source on another host was not checked.** Sources hosted anywhere other than GitHub are not fetched by this endpoint. The report notes that they will be checked when the marketplace actually synchronizes.